An engineering director, Nadia, is asked whether a sample project for policing agent network access can go into production unchanged next month, with a model reviewing access requests.

The project is the `openshell-policy` quickstart in Anthropic's claude-quickstarts repository, for Claude Managed Agents on NVIDIA OpenShell. It describes itself as a reference implementation, "a complete, working shape, written to be read and adapted." It was tested with OpenShell 0.1.2 and its Docker driver only.

Two parts had been covered by tests alone. The `claude` review mode, which uses the Claude reviewer, is one, and the README says to treat it as experimental. The other is the admission check of web tools, MCP servers and listed agents, which was tested against the SDK's types for the session's resolved agent. Nadia plans her own trials of both before relying on them.